Anthropic's AES case study reports three headline results from the global energy company's use of Claude via Google Cloud for safety audits. Audit accuracy increased by 10-20%, audit results were generated 96% faster, and audit costs were reduced by 99%. The case study credits Claude's natural language processing capabilities, accessed through Google Cloud, as the means by which AES reached these figures.